A platform engineer notices that the company's brand-voice and sales-proposal workflows are loading in developers' terminal coding sessions. Nobody on the engineering side installed them, and she would prefer to keep them out.

The cause is skill syncing. Skills are packaged workflows, and those that an owner provisions for a Claude Team or Enterprise organization also load in Claude Code for users who sign in with their Claude account. Her developers sign in that way, so they receive what the organization provisioned.

To stop skills from syncing to Claude Code, she sets `syncClaudeAiSkills` to `false` in Claude Code managed settings. The setting belongs in Claude Code's managed settings, not on the Plugins & skills page where the owner added the skills. An organization that wants provisioned skills in Claude Code needs no such change.